To get a first test running, Kwame was about to paste a database URL and an Okta client secret straight into the config file that gets copied into his container image. He is deploying Claude apps gateway, the private endpoint that Claude Code users sign in to, on ECS Fargate.

Anthropic's worked AWS example, which is not a supported production deployment, keeps secret values out of `gateway.yaml`. They live in AWS Secrets Manager, and the container's `secrets` array in the ECS task definition references each one by ARN in `valueFrom`:

```json
"secrets": [
  { "name": "GATEWAY_JWT_SECRET",   "valueFrom": "<gateway-jwt-secret ARN>" },
  { "name": "OIDC_CLIENT_SECRET",   "valueFrom": "<gateway-oidc-client-secret ARN>" },
  { "name": "GATEWAY_POSTGRES_URL", "valueFrom": "<gateway-postgres-url ARN>" }
]
```

The task definition injects the three as environment variables, and the config resolves them at boot through references such as `${OIDC_CLIENT_SECRET}`. Kwame takes each ARN from the output of the `aws secretsmanager create-secret` call that made the secret.